**How do I delete an agent in Claude Managed Agents? Can't find the method.**

No delete method exists for agents. In the beta Managed Agents SDK for Python and TypeScript, `client.beta.agents` offers `create`, `retrieve`, `update`, `list` and `archive`. Go has `New`, `Get`, `Update`, `List` and `Archive` on `client.Beta.Agents`.

To retire an agent, archive it, but check first that you are finished with it. Archiving is permanent: the agent turns read-only, new sessions can't reference it, and there is no unarchive.

An agent's versions have their own listing call, which is `client.beta.agents.versions.list` in Python and TypeScript and `client.Beta.Agents.Versions.List` in Go.